`references/honest-limits.md` is a reference file in binder-gauntlet, a skill in Anthropic's life-sciences GitHub repository (anthropics/life-sciences) for designing and checking de novo miniprotein binders. The file is headed "Honest-limits language (use verbatim or close to it)" and supplies caveat sentences for Claude to put in the design dossier. Its sentences fall into three groups: binding evidence, developability and scope. Together they state what the computed results can and cannot show about a set of binder designs.